"Apply the change" is the step that puts a prepared Claude Enterprise MCP tunnel upgrade into effect. On Kubernetes, use the new release's chart version and digest, and record both, since later changes to the install need them. On a single Docker Compose host that has to keep serving, follow the procedure that applies the change with no gap. Otherwise, use the regular procedure for applying a change.